Feature flags and the Smart Embed version path need to stay aligned when the Zoom Contact Center softphone is embedded in a CRM. The instruction, "Keep feature flags aligned with Smart Embed version path," follows the steps for loading the iframe, handling postMessage events and routing screen-pop. It appears in the Smart Embed CRM integration scenario of the Zoom plugin's contact-center skill, in Anthropic's knowledge-work-plugins GitHub repository.